**Claude won't respond in one of our Slack channels, and the only odd thing about it is that an outside guest is in there. Related?**

Quite possibly. By default, Claude Tag blocks Claude in Slack channels with a guest present. Claude Tag is in beta on the Team and Enterprise plans.

The default matters because of how channel access works. As the beta stands, Claude carries the channel's access no matter who is talking to it. A guest channel would therefore put people outside your organization in front of Claude's channel-scoped access. That counts as a new kind of reach for Claude, so any decision about guest channels should go to your organization's risk owner.